The Celigo connector is listed in the Claude marketplace on claude.com under the line "Build and manage automations across hundreds of apps." It is added to Claude from that listing, and its purpose is to let people create and manage those automations from Claude. Celigo is the company whose product is the automation platform integrator.io.